Growth Opportunities and Operations are two chapters in the Confidential Information Memorandum (CIM) outline of cim-builder, a skill in Anthropic's Investment Banking plugin. Growth Opportunities covers organic growth levers (new products, markets, pricing), M&A or add-on opportunities, operational improvements, technology investments and white space analysis. Operations covers organizational structure, key personnel, facilities and geographic footprint, technology and systems, and supply chain and vendor relationships.